`service_tier: "priority"` marks requests made under a Priority Tier commitment in `/v1/organizations/analytics/usage`, one of the beta Usage and Cost Analytics endpoints on Claude Platform. The same requests contribute zero token cost to `/v1/organizations/analytics/cost`. The fee for the commitment itself is not included in this analytics data either.